Four options go to the lawyer when legal research on a regulation comes back thin. The query can be broadened; another research tool can be tried; the web can be searched, with results carrying the tag `[web search — verify]` and needing a check against the issuing authority before reliance; or the item can be flagged as unverified and the work stopped. Claude presents them after reporting the number of results the tool returned, as directed by reg-gap-analysis, a skill in the privacy-legal plugin of Anthropic's claude-for-legal repository.